A nightly job at a logistics startup points Claude Sonnet 5.6 at slow route-calculation code, with tools for editing files. In the morning, the log holds a tidy list of ideas and the repository is unchanged. The job's prompt read:

```text
Can you suggest some changes to improve this function?
```

Claude's latest models are trained for precise instruction following, and they benefit from explicit direction to use tools. Asked to suggest, Claude Sonnet 5.6 will sometimes give suggestions and stop there, even when the developer intended the edits to be made. Wording that states the action gets the action:

```text
Change this function to improve its performance.
```

The same pattern applies to any task sent through the Claude API, including a login fix:

```text
Make these edits to the authentication flow.
```

The developer rewrites the job's prompt as a direct command, and Claude implements the changes.